**No traces although Claude Code has tracing on**

A device can have tracing switched on in Claude Code's settings, even its managed settings, and still send no traces from Claude Desktop on third-party (3P). From Claude Desktop 1.52386.0 onward this is expected whenever a collector address is configured in `otlpEndpoint`. In that situation, Claude Code's tracing settings don't determine whether chats, tasks, or Code sessions export traces, which are a beta feature. One Claude Desktop key does, and an unset or `false` value means no traces. To receive them at the OpenTelemetry collector, set `otlpTracesEnabled` to `true`.